`top_k`, `top_p` and `temperature`, known together as sampling parameters, should be absent from Messages API requests to Claude Haiku 5.5. The removal applies to every starting model, whether the code previously called Claude Haiku 4.5, Claude Haiku 3.5 or Claude Haiku 3. A migrated request omits all three:

```json
{
  "model": "claude-haiku-5-5",
  "max_tokens": 16000,
  "messages": [{ "role": "user", "content": "..." }]
}
```